**Worked example: moving a startup URL elicitation into a tool call**

A team runs a Model Context Protocol (MCP) server over Streamable HTTP behind a load balancer. Right after initialization, the server sends the client an unsolicited URL elicitation, a form of elicitation, which is how a server gathers additional input from the user. Only one of its tools uses the result. The team wants to follow SEP-2260, the Final MCP proposal created on 2026-02-16.

**Step 1: defer the request.** SEP-2260 encourages servers that send unsolicited requests after initialization to perform them lazily, within a client-to-server request that requires the information. The team removes the startup request and sends `elicitation/create` while processing the `tools/call` request for that one tool.

**Step 2: confirm the category.** The server now sends server-to-client requests only within tool handlers. That placement needs no change under the proposal, as do resource and prompt handlers and requests made synchronously while processing a client request.

**Step 3: account for the longer call.** The elicitation is now nested, so the tool call lasts until the user has responded. Implementers MUST ensure that transport timeouts accommodate human-in-the-loop delays, which may be unbounded. The team reviews its HTTP request timeout with that in mind.

**Step 4: handle the load balancer.** A short timeout enforced by infrastructure may terminate the connection while the user is still deciding. On Streamable HTTP, transport-level SSE keepalive mechanisms SHOULD be used to hold the connection open and reset timers, so the team adds them. It MAY also send `ping` requests to check responsiveness at the protocol level.

The team finishes by comparing its design with the current MCP specification, since a Final SEP does not reflect later protocol changes.